**Q: Claude Enterprise has lots of security features, so it's FedRAMP authorized too, isn't it?**

It is not. Anthropic's Claude for government page describes Claude Enterprise as "Not FedRAMP authorized today" and positions it for government uses that don't require FedRAMP authorization. Anthropic does say Claude Enterprise has enterprise-level security features that meet many standards of highly regulated industry, but those features are separate from FedRAMP authorization. The product Anthropic names as its FedRAMP High offering is Claude for Government. That product is not at full feature parity with Claude Enterprise; for example, it has no web-based experience or mobile access.